"Latency optimization on the Claude API" is the title of a cookbook published by Anthropic. Its subject, as the title says, is latency work for applications built on the Claude API, meaning the effort to shorten the wait for results. The cookbook is hosted on platform.claude.com under the cookbook path, and its full address is https://platform.claude.com/cookbook/latency-optimization-latency-optimization.